**Refining the output of /init**

`/init` in Claude Code generates a CLAUDE.md, the project's Markdown memory file, and the result can be refined in a few steps. Read what Claude wrote and cut any line you wouldn't bother telling a new teammate. Add one correction you find yourself repeating. Then start a new session, ask for something that correction covers and check whether Claude followed it.